**Old thread fails, new threads work**

When a Slack thread created weeks ago breaks identically each time you retry, yet fresh threads with Claude run fine, repeating the attempt is unlikely to help. The old thread may no longer match how your organization is set up today. The cause is a property of Claude Tag threads: each one retains the custom instructions, plugins, and skills it started with, so later changes to the setup leave it behind.